**One step before switching on screening**

The agent that manages room bookings at a university library hasn't had its dependencies touched in months. Lena, the systems librarian, wants the server to start screening calls to the library's own tools, and she asks whether editing the tool definition is enough.

She needs to update the SDK first. Under auto mode for custom tools in Claude Managed Agents, in beta as of December 9, 2026, the server allows, denies or asks about each call, but the developer's app still runs the tool. The verdict arrives as `evaluated_permission` on each `agent.custom_tool_use` event, and the app has to check it. The tool runners and environment workers in the latest SDKs do that automatically. Older ones can run denied calls.

So the order for Lena is to update, and then set `permission_policy` to `{"type": "auto"}` in the tool's definition.